An IT technician at a furniture retailer, Yuki, is asked to change how employees log in to Claude so that it matches the company's other tools. The same ticket asks her to review the organization's feedback options. She was given the Admin role on the Claude Team plan and expected that to be enough.

It isn't. On Claude Team and Enterprise plans, managing SSO (single sign-on) and authentication is reserved for Owners and the Primary Owner. Managing feedback settings follows the same rule. Neither Admins nor Users hold these two permissions.

Yuki can have an Owner or the Primary Owner make the changes. If she will be looking after sign-in regularly, one of them can change her role to Owner, because those two roles are the ones allowed to modify roles.